**My export job retried after a timeout and now I see the same event twice. Is the Compliance API Activity Feed broken?**

No, that is expected. The Activity Feed in Anthropic's Compliance API (`GET /v1/compliance/activities`) should be treated as at-least-once delivery. If you paginate correctly, every activity comes back one or more times. When a run fails partway and you retry it, the feed can hand you activities that you already stored during the failed attempt.

Handle this on your side by deduplicating on the activity's `id` field. For example, make `id` the unique key in your storage, so that a re-delivered record is recognized as one you already hold and is not counted a second time.